The Ruby LSP plugin for Claude Code has an extensible add-on system. According to its Claude marketplace listing, the system supports Ruby LSP Rails, RSpec and other community extensions. These add-ons extend a plugin that integrates the Ruby Language Server into Claude Code and already provides navigation, refactoring, analysis and formatting features for Ruby projects.